**Cloud sessions, cloud scheduled tasks, and Artifacts by plan**

Cloud sessions, cloud scheduled tasks, and Artifacts are Claude Code features available on all five Claude subscription plans: Pro, Max, Ultra, Team, and Enterprise. One condition is specific to Enterprise, where cloud sessions require a seat that includes Claude Code. This plan availability holds when signing in with a claude.ai account, and Enterprise organizations with the HIPAA configuration applied have some plan features turned off.